"Take control" is the option in Claude's cloud browser that lets a user operate the browser for a step such as signing in. It shows only while a page is open in the browser. If the browser has stopped, the user can ask Claude to open the page again. The cloud browser runs on Anthropic's servers and is in beta, rolling out gradually on Pro, Max, and Ultra plans.